A data analyst wants to show his manager why their report-search prototype needs more work, and he is looking for a concrete failure case instead of a theory.

The Claude Academy course "Claude with Amazon Bedrock" supplies one in its RAG (retrieval-augmented generation) example. A query for the incident ID "INC-2023-Q4-011" should have retrieved two sections of a document: Cybersecurity and Software Engineering. Semantic search, which uses embeddings to find conceptually related content, returned Cybersecurity and Financial Analysis instead. One correct section was found, one was missed, and an unrelated section took its place, because semantic search focuses on meaning rather than exact text.

The analyst can present the course's remedy too. Running the same query through BM25, a lexical search algorithm that favors exact matches on rare terms, surfaced Software Engineering and Cybersecurity, the sections that actually discuss the incident.